Tool search fields in a Claude Code request can be refused by an endpoint that doesn't accept them, for example behind a gateway that drops the `anthropic-beta` header. The sign is a 400 `Extra inputs are not permitted` message that names `defer_loading` or `tool_reference`. Claude Code can answer such a rejection by making one more attempt with the tool search fields removed. Getting that retry requires updating to Claude Code v2.1.305 or later.